A developer maintaining a plant's automation is reading a generated YAML file of design variants. He finds masses, volumes and statuses, but nothing saying whether a heavier part is better or worse, and nothing about which options break a hard requirement. He wonders whether the file is incomplete.

It is complete. The file is a variant manifest from the claude-for-manufacturing plugin in anthropics/claude-plugins-official, and its contract leaves both items out by design. The consuming skill, `trade-study-report`, loads two things separately alongside the trade study matrix, which holds criteria, weights and scores. One is criterion direction, stated per criterion as lower-is-better or higher-is-better. The other is constraint compliance, meaning whether each option meets the hard requirements. The manifest from `design-space-explore` supplies only variants and measured properties, so he should look for direction and compliance among the inputs that `trade-study-report` brings in itself.